**Resumable Messages at a glance**

Resumable Messages is a Claude Platform feature under which a request can pause, whether or not it streams its output. The feature is in beta and uses the beta header `resumption-2026-10-08`. Its beta status also sets the legal basis: Anthropic provides it under the customer's agreement, for example the Commercial Terms of Service, together with the Beta Services section of the Service Specific Terms.